While checking user access, a systems administrator at a research institute notices that colleagues have differently labeled seats. This puzzles him, because he had read that Claude Enterprise has only one kind of seat. The labels show which billing model his organization is on. In Organization settings > Organization and access, an organization provisioned before the transition to the single Enterprise seat may see two seat types named "Chat" and "Chat + Claude Code". That is one of the two legacy plan types. The other is the seat-based plan, whose seats are called Standard and Premium. If he sees either pair of names, his plan is a legacy one, and the description of current Enterprise seat billing is not the one to follow. Both legacy plan types move to the single Enterprise seat at their next renewal.